A small team runs an invoice-sorting service on an Azure VM. The service calls the Claude API with a long-lived key pasted into a config file, and the team would prefer that the VM prove who it is using the identity Azure already gave it.

Workload Identity Federation does this: the workload trades a token issued by Microsoft Entra ID for a short-lived Anthropic access token. To set up the Anthropic side, open the Workload identity page in the Claude Console at `platform.claude.com/keys/workload-identity`, click **Connect workload**, and pick the **Microsoft Entra** tile.

The wizard takes the team through three resources and creates each one: it registers the issuer (the Entra tenant that signs the tokens), creates a service account, and creates a federation rule that matches the managed identity's token claims. A team that scripts its setup can send the same values to the Admin API instead.